Search in the Canopy project management app has a default limit of 20, adjustable from 1 to 50, and its type is 'all' unless 'issues' or 'projects' is chosen. The query text `q` cannot be empty, and a project ID is optional. Those rules form `SearchQuerySchema`. Results come back as two arrays, each empty by default, and a total, under the Zod object `SearchResultSchema`. The Canopy build plan in Anthropic's archived `riv2025-long-horizon-coding-agent-demo` repository defines both in `search.ts`.

```typescript
export const SearchResultSchema = z.object({
  issues: z.array(IssueSchema).default([]),
  projects: z.array(ProjectSchema).default([]),
  total: z.number(),
});
```